**Keeping session content out of Cowork monitoring events**

Prompt text, model responses and tool inputs can appear in the events that Cowork monitoring in Claude Desktop delivers to an organization's OpenTelemetry collector. Limiting those events to metadata takes a policy value made of an opening and a closing square bracket. A blank value doesn't work: Claude Desktop treats an empty string like a missing key, so session content can still be sent. The Claude Desktop policy key that takes the brackets is `otlpContentCapture`, shown here in its macOS form:

```xml
<key>otlpContentCapture</key>
<string>[]</string>
```